**What happens to a cancelled MCP request on the server?**

Once a client cancels an in-flight request, a Model Context Protocol (MCP) server goes silent about it: sending any more messages for that request is prohibited at the MUST NOT level. Halting the underlying work is a SHOULD, to be done as soon as practical. Both obligations come from the request cancellation rules of SEP-2575 ("Make MCP Stateless", Final, created 2025-06-18). Because that proposal is preserved as a historical record, the current specification and its changelog take precedence where they differ.